**What Anthropic learns about a declined card**

Anthropic does not receive detailed information from issuing banks about the specific reason a card was declined on a Claude purchase. The issuing bank is the bank that provided the card to the cardholder. Since Anthropic lacks those details, a customer who wants to know why a payment failed should contact the issuing bank directly and ask. The bank may be able to provide additional information or insights that help resolve the issue.